Ana coordinates international hiring for a translation company. Her questions tend to involve workers abroad, amounts in other currencies, contractors and dates. Looking at whether to connect BambooHR to Claude, she wants to see if the tool list touches her kind of work or only covers employees, leave, hiring and goals.

The BambooHR listing in the Claude marketplace includes four further tools whose names line up with her topics: `get-bhr-global-worker`, `convert-remote-currency`, `get-remote-contractor-eligibility-questionnaire-schema` and `calculate-date`. The listing also says that customers hiring through BambooHR's employer of record offering can see global workers, outstanding onboarding steps, and which countries they can hire in. Ana notes the four tool names and confirms whether her company hires through that offering, since the global visibility is described for those customers.